One beta header is all that application-triggered summaries require on the Claude Messages API. Consider a tutoring app that condenses a lesson whenever a student finishes a unit. It sends the conversation with the `compaction` parameter, gets back a signed summary block, and places that block first in later requests. Both the summary request and each request holding the block must include the header. The feature is on-demand compaction, available in beta on select models, and the header's value is `compact-2026-09-04`.